A QA engineer named Lena keeps getting tickets that say only "the assistant is slow." Her stopwatch gives one number per request, and it doesn't tell her whether users wait for the answer to start or for it to finish.

The Claude Cookbook notebook "Latency Optimization on the Claude API" splits latency into three measurements. Time to first token (TTFT) is how long it takes to see any response from the model. Time to last token (TTLT) is how long it takes to get the entire final response. Output tokens per second (OTPS) is the rate at which the response is generated between those two points. If Lena records all three, a long blank screen shows up as high TTFT, while text that trickles out shows up as low OTPS.